**Linked billing connections are held by the organization**

Linked billing, part of the Claude Platform OAuth beta, lets a customer's Claude organization pay for the usage that an app bills to it. One person approves the app, but the resulting connection is held by the entire organization. If the approver leaves, the app remains linked. Management is open to any member with the Admin or Billing role, on the Linked platforms page of the customer's Claude Console: `https://platform.claude.com/keys/linked-platforms`.